**Q: What's the difference between the "basic" and "post" client secret options on an MCP OAuth vault credential, and how do I rotate the secret?**

They differ in how the OAuth client secret reaches `token_endpoint`, the URL used to refresh the access token. Under `auth.mcp_oauth.refresh.token_endpoint_auth` in the Anthropic Terraform provider's `anthropic_beta_vault_credential` resource, `client_secret_basic` sends it with HTTP Basic authentication and `client_secret_post` sends it in the POST body. Each block takes the secret in `client_secret_wo`, which is sensitive and write-only. Terraform never stores that value, so change `client_secret_wo_version` to send a new secret in place.

```terraform
token_endpoint_auth = {
  client_secret_post = {
    client_secret_wo         = "new-client-secret"
    client_secret_wo_version = 2 # was 1
  }
}
```